`display_name` is an optional string in the body of the Claude API's beta Update Bundle Credential request. It sets the name of a Claude Tag Bundle credential, the secret that a Bundle holds for an outside service. The name is a single line of up to 255 characters. Leaving the field out keeps the current name unchanged.

```json
{
  "display_name": "Internal billing API"
}
```